**Q: Can I use `claude_artifact_sent_to_partner` to see the exported file's name and confirm that the other app imported it?**

Neither is available from this record. The Compliance API (`GET /v1/compliance/activities`) logs one `claude_artifact_sent_to_partner` activity for each send of an artifact export to a partner, a third-party application in Claude's connector directory. It is recorded whether or not the partner went on to retrieve the file, and the partner's own import falls outside the record. The file's name and its contents are not recorded.

What you do learn is who sent it, because the sending member is the `actor`. The activity is recorded in the organization of the artifact's owner, so search for it there.